Questions about a candidate's criminal record and past pay may be restricted depending on where the person will work, so an offer review looks at both. One check determines whether a jurisdiction or locality limits when, or how broadly, criminal history can be asked about; this is called ban-the-box. The other determines whether the jurisdiction limits asking about or relying on prior salary. Claude is told to research both under the hiring-review skill in Anthropic's employment-legal plugin, published in claude-for-legal.